The domain in a link tells you which Claude Opus 5 document it opens. A link on www.anthropic.com ending in `/claude-opus-5-system-card` leads to safety evaluations and deployment decisions, and that document is the system card. A link on platform.claude.com whose path runs through `/release-notes/system-prompts/overview` and ends in `#claude-opus-5` lands in the Claude Platform release notes. What it shows is the text the model uses on claude.ai and in the Claude apps, which is the Claude Opus 5 system prompt.